# Checklist: retiring a vendor that Claude reaches through Claude Tag

Your team is dropping a billing vendor, and Claude should stop calling it from Slack. The vendor's API key is stored as a credential in a Claude Tag Bundle, which is where Claude Tag keeps secrets for outside services. These steps use the Python SDK and the Claude Tag API (beta, Claude Enterprise organizations only), with a key that has the `write:claude_tag` scope.

1. **Decide whether you might need the credential back.** A deletion is permanent. No API response contains the secret, so recreating the credential later depends on a copy that you kept yourself.

2. **Check `read_only`.** When it's `true`, the API can't remove the credential, and the deletion has to happen in claude.ai.

3. **Otherwise, delete it by ID.** Pass the credential's `apc_` ID first and the Bundle's `capp_` ID as `bundle_id`:

```python
import anthropic

client = anthropic.Anthropic()

deleted = client.beta.organization.claude_tag.bundles.credentials.delete(
    "apc_01SvpyRQK3nN6eH9uhRA7n1q",
    bundle_id="capp_011CZkZjLP1cWxj5EtMmdgbq",
)

print(deleted.bundle_credential_id)
```

4. **Record what was removed.** The delete response names the removed credential in `bundle_credential_id`. Other SDKs spell the field differently: `bundleCredentialId` in Java, `bundleCredentialID` in PHP, and `BundleCredentialID` in both C# and Go.

5. **Allow about a minute.** The access that the credential gave Claude ends within that time.

6. **Deal with the key at the vendor.** Removing the credential from the Bundle doesn't invalidate the key, which continues to work at the service. If the key has leaked, revoke it with the vendor as well.